Rollback in Claude Managed Agents means pointing new sessions at an earlier agent version. Past versions are immutable and stay in the agent's append-only history, so the configuration that worked before a bad change is still there. If version 9 introduced a system prompt that regresses, new sessions can be pinned to version 8 while the problem is debugged. In the Python SDK:

```python
session = client.beta.sessions.create(
    agent={"type": "agent", "id": agent.id, "version": 8},
    environment_id=environment_id,
)
```